**`disableAutoUpdates` in Claude Desktop on 3P**

`disableAutoUpdates` is the configuration key that stops automatic updates of Claude Desktop in a third-party (3P) deployment. An administrator sets it to `true` in the same place where `releaseChannel`, the key that picks the `stable` or `staggered` channel, would be set. In the admin console, the equivalent control is the **Block auto-updates** switch on the **Telemetry & updates** page. Linux is the exception: `disableAutoUpdates` doesn't stop updates of the standard package there, because new versions arrive through apt. On Linux devices, turn off Anthropic's apt repository to stop them.